**Claude Code Security: who handles sandboxing and scaling**

Claude Code Security takes over the operational work of running a vulnerability-finding agent. As the Claude Cookbook's vulnerability detection agent tutorial put it on April 22, 2026, you point the product at a repository, and Anthropic handles the sandboxing and the scaling. It is therefore an alternative to building your own find-and-triage agent on the Claude Agent SDK, where isolating the agent and spreading its work across a real repository are jobs left to you.